Create Tunnel Certificate, the endpoint in the Claude API's Tunnels API (research preview) that registers a CA certificate on a tunnel, accepts two optional string headers: `anthropic-version` and `anthropic-workspace-id`. They sit alongside `anthropic-beta`, in which requests must send `mcp-tunnels-2026-06-22` because the endpoint is in beta.